**Following one tool call through each permission policy**

Picture an agent in Claude Managed Agents deciding to call a tool. What comes next depends on the `permission_policy` in force, a setting available on the agent toolset (the built-in tools), on MCP toolsets and on custom tools.

**Path one: `always_allow`.** The call executes with no stop. Built-in tools and custom tools take this path unless told otherwise. A custom tool is run by your application, so its call is handed to you marked `allow`; under any policy, acting on the outcome for a custom tool is your code's job.

**Path two: `always_ask`.** The session goes quiet. It emits `session.status_idle`, whose `stop_reason.type` is `requires_action`, and stays paused until a `user.tool_confirmation` event arrives. MCP toolsets begin here by default. With async tools, only the call awaiting confirmation waits, and the idle event might not come.

**Path three: `auto`.** The server considers the tool, the input and the session so far. It may run the call, deny it, or pause for you. No toolset of either kind gets this policy without an explicit setting, and it is the recommended choice for the agent toolset.

Paths two and three meet at the pause, and the reply is identical:

```json
{ "type": "user.tool_confirmation", "tool_use_id": "sevt_def456", "result": "deny", "deny_message": "Read .env.example instead" }
```

Copy `tool_use_id` from the event ID (`sevt_...`, never `toolu_...`) of the `agent.tool_use`, `agent.mcp_tool_use` or `agent.custom_tool_use` event that raised the question. A single `events` request may settle several calls. A call the server denied under `auto` cannot be overridden; confirming it returns a 400.